A local newsroom's engineer has written test cases for the headline-style instructions that Claude uses. She has spent an hour hunting for a button or command that executes them and reports a score.

The search can stop. Her instructions are an Agent Skill on Claude Platform, and there is not currently a built-in way to run Skill evaluations. Developers can create their own evaluation system. Hers needs to take each test's task, input files and list of expected behaviors, try the task with the Skill, and check the outcome against that list.

The effort is justified because evaluations are the source of truth for measuring a Skill's effectiveness. When an editor says the headlines seem sharper, the engineer can confirm or refute that by running the evaluations and comparing them with the baseline she measured without the Skill.